**Q: What sits at the top of an S&P Global Corp Dev tear sheet, and what changes if the target is private?**

In the S&P Global tear-sheet skill from Anthropic's financial-services repository, the company header of the Corporate Development (Corp Dev) tear sheet shows the company name, ticker and exchange, HQ location, founded date and employees, enterprise value, ownership type and a Strategic Relevance line. Ownership type is a label such as public, PE-backed (private equity) or founder-led. Strategic Relevance is one sentence on why the target is attractive to an acquirer.

Two fields depend on whether the company is listed. Ticker and exchange are omitted for a private company. The enterprise value field carries market cap for a public company and the latest valuation for a private one.